A fully documented journal entry shows what it records and why, in a clear and specific memo, and how its amounts were derived. It points to underlying source documents, such as purchase order (PO) numbers, invoice numbers, contract references or the payroll register. It states the accounting period, who prepared it and when, and carries evidence of review and approval under the authorization matrix. It also indicates whether it auto-reverses and on what date. Anthropic's finance plugin sets these seven items as the supporting documentation for every entry in its `journal-entry-prep` skill.